A product designer at a tutoring company has sketched a lesson screen for the firm's Windows app, with the tutor's video at the top, students along the side and the company's own buttons below. She asks the engineer whether Zoom's standard meeting window can be replaced with this design.

It can, with Custom UI mode in the Zoom Meeting SDK for Windows. As the Custom UI architecture page of the Zoom plugin (a partner-built Claude plugin) describes it, this mode lets an app create its own meeting window instead of using the SDK's default meeting UI.

The work is divided in two. The SDK renders the video into the app's window using Direct3D. The app controls everything around that video: all layout, window management and UI elements. The designer's arrangement and buttons therefore become the engineer's code, while drawing the video frames stays with the SDK.